**Choosing how to get Claude for PowerPoint to your users**

The Claude for PowerPoint add-in can reach people by three routes: admin deployment from Microsoft AppSource, admin deployment from a custom manifest XML file, or self-installation.

*Is "Let users access the Office Store" on, or can you turn it on?* Deploy from AppSource. In the Microsoft 365 Admin Center, enable that setting under Settings, Org Settings, User owned apps and services. Next, go to Settings, Integrated apps, Add-ins, search for "Claude for Microsoft 365", and assign it to the organization or to chosen users or groups.

*Is the Office Store setting disabled?* Admin-deployed add-ins may then fail to appear for users, so use the manifest. Download https://pivot.claude.ai/manifest-powerpoint.xml and keep it in a secure location. Sign in at admin.microsoft.com, open Settings, Integrated apps, and select "Upload custom apps". Choose "Office Add-in", then "I have a manifest file on this device", and upload the file. Assign the entire organization, specific users, specific groups, or just yourself for admin testing, review the settings, and select "Deploy".

*Is your admin role activated through Microsoft Entra Privileged Identity Management (PIM)?* The Integrated apps page does not recognize roles activated that way, so deployment fails. Microsoft tracks this known issue as ID 11126536. Deploy from an admin account that holds the required role as permanently active rather than PIM-eligible.

*Is one person waiting while the PIM problem blocks deployment?* Individual users can still install the add-in themselves. They open the "Claude for Microsoft 365" listing on AppSource, select "Get it now", open PowerPoint, activate the add-in, and sign in with a Claude account.